One observability dashboard can hold Claude Platform spans with different zero data retention (ZDR) eligibility, because each OpenTelemetry span inherits eligibility from whatever produced it. Trace data that comes out of Claude Managed Agents falls outside ZDR, since that product isn't eligible. The endpoint to which ZDR eligibility for OpenTelemetry tracing applies is the Messages API's `/v1/messages`. Even there, check whether the request uses a Covered Model, because restrictions apply to those models.